**Q: My Claude Managed Agents agent has effort set to high. If I swap the model for just one session, the effort setting still applies, right? I figured overrides get merged.**

It doesn't carry over. In Claude Managed Agents (beta), a per-session `model` override takes the place of the agent's whole `model` object. Since `effort` (the effort level) lives inside that object, the agent's own value is not brought into the session. To run the session at a particular level, include `effort` in the `model` object of the override, for example:

```json
{"id": "claude-opus-5-6", "effort": "high"}
```

The override affects only that session, so the stored agent keeps its original model and its `effort` setting.